**The same user message with a linked diagram works on my colleague's self-hosted Claude Managed Agents server, but on mine the agent seems to have only the link. What could differ?**

Compare how the two servers reach the model. A `url` source in a user message loads if the server calls the Claude API with no model gateway. In any other setup, such as a cloud provider or a gateway, the model receives only the URL and not the file.

To avoid depending on that, send the content itself. Use a `base64` source for an image or a document, or a `text` source for a document.

Workers face a stricter rule: if a worker's tool result contains a `url` source, the server rejects it with a `400` error.